Changing records in PocketSmith from Claude relies on a set of tools that write data. To add records there are `create_account`, `create_attachment`, `create_category`, `create_event`, `create_institution` and `create_transaction`. To remove them there are `delete_account`, `delete_attachment`, `delete_category`, `delete_event`, `delete_institution` and `delete_transaction`. Rounding out the set are `create_category_rule`, `assign_transaction_attachment` and `delete_forecast_cache`. These data-modifying tools are listed for PocketSmith Complete Access, the full-access PocketSmith connector in the Claude marketplace.